**Q: When an MCP server rejects a tool call, my plan is to log it, skip it, and quit the chat if the query fails. Is that reasonable for a Rust client?**

The Rust version of the Model Context Protocol (MCP) "Build an MCP client" tutorial recommends otherwise. Each `tool_use` block, which is Claude's request to run a tool, should get an answer. Send the rejected call back to Claude as a `tool_result` with `is_error` set.

A failed query shouldn't end the interactive session either. Report the error and keep accepting input, as the tutorial's chat loop does:

```rust
match self.process_query(query).await {
    Ok(response) => println!("\n{}", response),
    Err(err) => println!("\nError: {:#}", err),
}
```

Finally, add context to errors at the process, MCP and model API boundaries. The `{:#}` format prints the whole `anyhow` context chain on one line.